A manager who knows the team's priorities well can quickly tell whether a first draft of next quarter's plan holds up, which makes it a good starting job: it is verifiable. Larger jobs can follow once results prove reliable. The work need not be tidy or short, and it may be unclear or run for hours or days. The user chooses an outcome they own, explains how they would judge it, and leaves the steps for Claude to propose. This is Anthropic's recommended path toward giving Claude Fable 5 in Claude Cowork more difficult work than AI usually receives.